**Finding the full version of Upstash's documentation plugin**

Someone looking for the skills, agents and commands that come with Upstash's library-documentation plugin should go to the GitHub repository upstash/context7, which holds the source code and the full plugin. The same plugin also has an entry in Anthropic's anthropics/claude-plugins-official repository, under `external_plugins`, the directory that holds third-party plugins as well as Anthropic's channel plugins. That entry sits at `external_plugins/context7` and is named Context7. Maintenance of it belongs to Upstash, a third party.